**`docker compose run --rm -T setup` and its token variant**

`docker compose run --rm -T setup` is the whole command when setup for a Claude Enterprise MCP tunnel needs no token, as with your own certificate authority (CA). In other cases, or after getting a new setup token, run this from the deployment directory and paste the token when prompted:

```bash
(
  printf 'Setup token: '; read -rs API_TOKEN; echo
  export API_TOKEN
  docker compose run --rm -T -e API_TOKEN setup </dev/null
)
```

The last line of the log is `init completed successfully`. Run setup on the first host only.